Matching an application's log of stop commands against a Claude Managed Agents event list calls for timestamps and neighbors rather than identifiers. A `user.interrupt` may carry an empty ID in the current implementation, which makes an ID join unreliable. One sent at the budget cap will have no match by any method, as it was never persisted. For the others, use the IDs of the surrounding events and the interrupt's `processed_at` value.